**`enabled` under `tools.memory_toolset_20261030.default_config`**

`tools.memory_toolset_20261030.default_config.enabled` is an optional Boolean on the Anthropic Terraform provider's `anthropic_beta_bedrock_agent` resource, a Managed Agents agent on Amazon Bedrock. It sets whether the memory tools are enabled and available to Claude by default. Left unspecified, it defaults to true. One caution applies: removing it from the configuration keeps the current value, but editing or moving the list entry can reset it.

```terraform
tools = [{
  memory_toolset_20261030 = {
    default_config = { enabled = false }
  }
}]
```